Breaking down Bing search performance by query, by page or by day is one of several tasks that the Claude marketplace plugin Bing Webmaster Tools by Markifact assigns to a single component. Its other listed uses include crawl stats, Bing keyword research, submitting URLs and sitemaps, and blocking or unblocking URLs. That component, which works in Bing Webmaster Tools through Markifact, is named `bing-webmaster`.